Reviewers at a restaurant point-of-sale vendor want small pull requests. When they ask their Claude Fable 5.1 agent to add a tip-rounding option, they don't want a rewritten README, renamed variables in other modules or a deleted legacy folder riding along.

The last paragraph of the recommended "Delivering work" system prompt block addresses those extras:

```text
Keep changes to what the request needs. Something else you notice worth doing — cleanup or documentation the task didn't call for, a change to a file the task didn't require — is a suggestion to make at the end, not a change to make; actions clearly beyond what the ask implies, and risky or destructive ones, still need the user's go-ahead.
```

The model can still point out the stale README, but as a closing suggestion that leaves the diff alone. Removing the folder is destructive and goes well past what tip rounding implies, so it waits for approval, as does any other risky action.